# How to package, upload and verify a custom Claude skill

These steps take a finished custom skill, meaning a folder that holds a `skill.md` file and any supporting files, into Claude. Skills require code execution to be enabled and are offered on Free, Pro, Max, Ultra, Team and Enterprise plans.

**1. Check the folder first.** Read `skill.md` for clarity. Confirm that its description accurately reflects when Claude should use the skill and that every file it references exists in the correct location. Run example prompts to see that Claude invokes the skill appropriately.

**2. Match the names.** The folder's name should be the same as the skill's name.

**3. Make the ZIP.** Compress the folder itself, so that the skill folder is the root of the archive. For a skill named my-skill, `my-skill.zip` holds these paths:

```
my-skill/skill.md
my-skill/resources/
```

Two layouts are wrong: loose files placed directly in the ZIP root, and a skill folder nested as a subfolder.

**4. Turn it on.** After uploading, enable the skill in your skills list.

**5. Exercise it.** Send several differently worded prompts that ought to trigger the skill, and read Claude's thinking to confirm that it loads the skill. When Claude passes over the skill on a prompt where you expected it, revise the description and try again.

**6. Roll it out, if you need to.** On Team and Enterprise plans, provisioning a skill for the organization makes it available to all of the organization's users.